**Naming the issuer in MCP authorization responses**

After a user logs in and consents, the authorization server redirects back to the Model Context Protocol (MCP) client with an authorization code. That response should also say which issuer produced it, using the `iss` parameter from RFC 9207, so this is a point to check when choosing a product for MCP. Any authorization server that sends `iss` is then obliged to declare the behavior in its metadata. The declaration is `authorization_response_iss_parameter_supported`.